A migration script that loops over your whole customer table and calls `POST /v1/user_profiles` for each row won't hit a ceiling on the total, since an organization on the Claude API can hold as many user profiles as it needs. It can still be throttled. Talk to your Anthropic account team ahead of the run, because they can raise the creation rate limit for it. Whenever the script exceeds that limit, the API answers with a `429` error and a `retry-after` header.